Each time a hotel signs up for a concierge service built on Claude Managed Agents, an onboarding script should give the agent a note on that hotel's house style. Running the script a second time for the same hotel fails with a 409.

The note goes into a memory store (public beta), a collection of text files that persists across sessions. In the Python SDK, `memories.create` is addressed by path and creates a memory there:

```python
mem = client.beta.memory_stores.memories.create(
    store.id,
    path="/preferences/house_style.md",
    content="Greet guests by surname and mention the rooftop bar.",
)
```

If the path is already occupied, the API returns `409` with `memory_path_conflict_error`, which includes `conflicting_memory_id`. That ID identifies the existing memory, and the script can pass it to `memories.update` when the text should change. The SDK sends the `agent-memory-2026-07-22` beta header automatically.